A property inspector asks Claude to upload site photos to a shared Google Drive folder and wonders whether colleagues can see where he took them. In Claude Desktop on 3P 20.10192.0 or later, the app removes location and camera details from a JPEG, PNG, WebP, HEIC, or AVIF photo before it sends the photo to a managed MCP server. Details that Claude Desktop can't read stay in the photo.

Google Drive has an exception. Photos that Claude uploads there keep their location and camera details if the user signed in to Google's own Drive server, and not to a gateway in front of that server. If the inspector signed in to Google's own server, people who can open such a photo in Drive can see where it was taken.